The `Dockerfile` in the Managed Agents MCP server quickstart (`managed-agents/mcp-server-typescript` in Anthropic's claude-quickstarts) targets Fly, Railway, Render and Cloud Run. Five values are set as secrets on the platform: `ANTHROPIC_API_KEY`, `CLAUDE_ENVIRONMENT_ID`, `MANAGED_AGENTS_MCP_TOKEN`, `ALLOWED_HOSTS` and `ALLOWED_AGENT_IDS`. The image sets `HOST=0.0.0.0`, and the server will not start on a non-loopback host until `ALLOWED_HOSTS` names the public hostname. TLS should be terminated in front of the server.